A security team at a software company is building a tool that helps its analysts defend the company's own systems. They have used Claude Fable 5 and ask whether Anthropic offers a model meant for this kind of work, and what it would do to their cost estimates.

Claude Mythos 5 is offered separately from Claude Fable 5 for defensive cybersecurity workflows. Access is restricted: it is available only to organizations verified through Anthropic's verification programs, such as the Cyber Verification Program, so the team's first step is getting its organization verified.

Their estimates carry over, because Claude Mythos 5 shares Claude Fable 5's specifications and pricing. That means a 1M-token context window, 128K max output, $10 per million input tokens and $50 per million output tokens.